**Misleading signals and reliable ones in a tau2-bench sweep**

The tau2-bench reference in the eval-audit-and-sweep skill (Anthropic's "Picking the Right Model" workshop) flags several places where the obvious reading is wrong. The comparison below sets each one beside what the skill relies on instead.

| Question | Misleading signal | What the skill uses |
|---|---|---|
| How slow is the agent? | Top-level `duration` in `results.json` | Sum of `messages[*].generation_time_seconds` where `role == "assistant"` |
| Has the sweep ended? | "background task completed" after `nohup python sweep_runner.py > out &` | A notification from the Bash tool's native background launch |
| Will one launch finish the grid? | A small subset finished in time | The size of the full grid against the timeout |

On latency, `duration` is rejected because it folds in retry backoff and the turns of the user simulator, whereas the summed assistant times give agent generation time per task.

On completion, the trouble is the `&`. From a shell-out tool it causes the shell to fork and report exit 0 straight away, so the notification arrives as the sweep starts and can look identical to a genuine finish.

On run length, the skill states that the Bash tool enforces a hard 10-minute timeout, background tasks included. One model at low concurrency may come in under that, yet the complete grid of 14 cells (model, thinking and effort combinations) times 3 trials usually will not, which is why the runner is built to be relaunched.